After adding a step that merges duplicate names, a data engineer at a trade magazine cannot tell whether the merge helped or which entities are still absent.

The Python evaluation in the Claude Cookbook guide "Knowledge graph construction with Claude" scores both versions for each document in the hand-labeled `gold` set. One is the raw extractor output, `raw_entities`. The other is the same entities mapped through `alias_to_canonical`, the dictionary from name variant to canonical name that entity resolution produces; unmapped names stay as they are. `norm` lowercases a name and applies the scorer's alias map.

```python
for doc_title, labels in gold.items():
    gold_names = {norm(e["name"]) for e in labels["entities"]}
    raw = {norm(e["name"]) for e in raw_entities if e["source_doc"] == doc_title}
    resolved = {
        norm(alias_to_canonical.get(e["name"], e["name"]))
        for e in raw_entities
        if e["source_doc"] == doc_title
    }
    missed = gold_names - resolved
```

The guide prints `missed`. Resolved recall can drop when the resolver picks a form like "Neil Alden Armstrong" that `alias_map.json` lacks. That is a scoring artifact, fixed by extending the alias map.